Before launching an agent that audits supply-chain contracts, a procurement-software team must pick how hard Claude Mythos 5.2 should work. One engineer argues for the top of the range, another for the bottom.

The dial is the effort parameter (`output_config.effort` in the Messages API), and the recommended starting level for Claude Mythos 5.2 and Claude Fable 5.2 is `high`. Most of the gain in capability is already there at `high`. Beyond it, improvements are uneven and depend on the task.

From that start, measurements decide the direction. Stepping up to `xhigh` is for the hardest long-running coding and agentic work, and only where the team has measured a gain. Stepping down to `medium` or `low` makes sense where the team's evals (its own test cases) show that quality holds.